**Acceptance test plan before agents go live**

*Scope:* an OAuth authorization server and an MCP server that will serve a self-hosted Claude Managed Agents deployment. The deployment signs JWTs called workload authorization grants and swaps them for access tokens.

*Why coverage matters:* the deployment's users create agents and pick the MCP server, the scope, and the tenant (`aud_tenant`). The authorization server therefore has to run every grant check on each request.

*Entry condition:* stop if any check can't be made, or if the authorization server or the MCP server serves several tenants. Don't accept grants in those cases. Have the operator ask their Anthropic account team first. Keycloak, which lacks some checks, is the one exception and has its own setup guide.

| # | Test | Run by | Expected result |
|---|---|---|---|
| 1 | `agent_id` check | Operator | `invalid_grant` |
| 2 | `scope` check | Operator | `invalid_scope` |
| 3 | Self-signed grant | You | Fails on its signature |
| 4 | Self-signed client assertion | You | Fails on its signature |
| 5 | Working token with two letters near its end swapped, sent to the MCP server | You | `401` |
| 6 | Valid token for another audience, sent to the MCP server | You | `401` |

*Configuration review:* the operator's tests cover rows 1 and 2 and nothing else, so confirm the remaining checks by reading your configuration. Among them:

- The agent lookup uses `iss` and `agent_id` together against the agents that the operator listed, and never `sub` (it can change) or a claim shared between agents.
- The agent is allowed to use the MCP server given in `resource`.
- A request with no `scope` parameter is checked against your default scope.